Reading cached tokens costs $0.10 per million on Claude Haiku 4.5, a tenth of that model's $1 base input rate. Writing tokens to the cache is priced by duration: $2 per million tokens for the 1-hour write and $1.25 per million for the 5-minute write. All three charges belong to the prompt caching feature, and the read price is not the same on every Claude model.